The **API authentication** screen and the client authentication dialog can both be postponed while creating a Linked billing (beta) app in the Claude Console. Each offers **Skip for now**: click it in the dialog that asks for client authentication, then once more on the **API authentication** screen. The Console creates the app anyway, and the settings of both are filled in afterward. In the meantime, the app's page displays a warning about what to set up next.